**When to use Claude Code cloud sessions**

Cloud sessions are the Claude Code option in which, by default, shell commands and file edits run in a virtual machine hosted by Anthropic. They fit two needs. One is having commands execute in a VM without provisioning any infrastructure. The other is delegating tasks from a device that has no local development environment. There is no setup effort and no Docker requirement, but you need a Claude subscription, plus a connected GitHub account to clone a GitHub repository.